Inventory reports for a customer-held Enterprise Frontier Safeguards (EFS) bucket are written by Amazon S3 itself into the bucket's `inventory/` and `safeguards-data/inventory/` folders. Anthropic's CloudFormation template permits this by allowing `s3:PutObject` to the service principal `s3.amazonaws.com`. The permission is narrow: `aws:SourceAccount` has to be the account that holds the bucket, `aws:SourceArn` has to match the bucket's ARN, and `s3:x-amz-acl` has to equal `bucket-owner-full-control`. The bucket policy statement that grants it is `S3DeliversInventoryReports`.